**Must we change models first?**

A meal-kit company has standardized on `claude-sonnet-4-6` and wants an agent that can run commands and edit menu files. The lead engineer asks whether that requires a newer model, and whether it works where they deploy.

Claude Managed Agents tools support `claude-sonnet-4-6`, so no switch is required. Other supported models include `claude-opus-4-8`, `claude-haiku-4-5-20251001` and `claude-opus-4-5-20251101`, along with `claude-opus-5-6`, `claude-sonnet-5-6`, `claude-haiku-5-5`, `claude-fable-5-2` and `claude-mythos-5-2`.

The feature is in beta and uses the beta header `managed-agents-2026-04-01`. It is offered in beta on three platforms: the Claude API, Claude Platform on AWS and Amazon Bedrock. Bedrock lacks the web fetch and web search tools, which doesn't affect the shell and file work that the menu agent does with `bash` and `edit`.